A subtitle studio processes a film backlog with a script that runs for hours on a token loaded into the environment. Two things go wrong: on one laptop the calls use an old key instead of the login, and on another they begin failing partway through.

Both are known pitfalls of `ant auth print-credentials --env`, the command in Anthropic's `ant` tool that prints a login's OAuth token as `ANTHROPIC_AUTH_TOKEN`. When `ANTHROPIC_API_KEY` is also set, the key wins, so it must be unset first. The token is also short-lived, and nothing refreshes a copy held in an environment variable. A long job has to rerun the command before expiry; `print-credentials` refreshes the token if needed.

```sh
unset ANTHROPIC_API_KEY
set -a; eval "$(ant auth print-credentials --env)"; set +a
```